**Deciding how to revise a moderation prompt in production**

Changes to a deployed Claude moderation system's prompts, keywords and assessment criteria should rest on measured results and happen in repeated rounds. Moderation is a classification problem, so classification metrics fit. Recall shows how much violating content the system catches, and precision shows how often a flag is correct. Tracking figures like these on a regular schedule, then feeding them into the next revision, is the practice that Anthropic recommends for Claude API moderation deployments under the name continuous evaluation and improvement.